The Claude support messenger and email are the two channels through which Anthropic supports Claude and Console accounts, and both are written channels. Phone support, video support and live chat support are not offered. One option exists for Enterprise customers: if they need a live working session, they can arrange it through their Anthropic account team. Which support options a person has within the written channels depends on their plan.